**Deeper reasoning that can also be read: assembling the request**

Two goals call for two separate settings when a TypeScript program queries Claude Opus 5.6 through the Claude API. Deeper thinking comes from `output_config: { effort: "high" }`. Thinking text that is not empty comes from `display: "summarized"`, placed next to `type: "adaptive"` in the `thinking` object. Both go into the same `client.messages.create` call, shown here with a multiplication question:

```typescript
await client.messages.create({
  model: "claude-opus-5-6",
  max_tokens: 16000,
  thinking: { type: "adaptive", display: "summarized" },
  output_config: { effort: "high" },
  messages: [{ role: "user", content: "What is 27 * 453?" }],
});
```